The quote-build skill of Claude for Manufacturing tells Claude to recompute setup amortization at each quantity the customer asked for. Setup is the one-time cost of preparing a machine for a job, and amortizing it means spreading that cost across the units ordered. The skill calls this calculation the most common arithmetic error in hand-built quotes, and also the easiest one to get right mechanically.